**`cargo add anthropic --features admin`**

This Cargo command turns on the Admin API methods of the Anthropic Rust SDK:

```bash
cargo add anthropic --features admin
```

Those methods are what a Rust project uses to register, check and attach an Amazon S3 bucket for customer-owned storage, the Enterprise Frontier Safeguards (beta) option that keeps Sealed Safety Data in your own cloud account. The requests also need an access token with the `org:admin` scope from an account that has the admin role.